`retries: list[Request] = []` is the starting point of the Python pattern for a second Claude batch of refused requests. Each refusal adds one item, made of the original `custom_id` and a `params` object with `model`, `max_tokens` and `messages`. The `if retries:` guard means that an empty list creates no batch. Below, `prompts` maps each `custom_id` to its original text.

```python
retries: list[Request] = []
for entry in client.messages.batches.results(batch_id):
    result = entry.result
    if result.type == "succeeded" and result.message.stop_reason == "refusal":
        retries.append(
            {
                "custom_id": entry.custom_id,
                "params": {
                    "model": "claude-opus-4-8",
                    "max_tokens": 1024,
                    "messages": [
                        {"role": "user", "content": prompts[entry.custom_id]},
                    ],
                },
            }
        )

if retries:
    batch = client.messages.batches.create(requests=retries)
```